**How do I get our brand folder into Claude Desktop on just my laptop?**

*I have a folder with our colors, fonts and a README. We use Claude Desktop on 3P (third-party). Where does it go?*

That folder is a design system: plain files that give Claude your brand when it makes designs and slide decks. Open **Settings > Design systems**, click **New design system**, and select **From a folder**. Pick the folder, check that `README.md` sits at its top level, and confirm. The design system takes its title from the folder's name, so name the folder well first.

On versions before 20.10192.0, **New design system** goes straight to the folder picker. Design systems need Claude Desktop 5.11492.0 or later, with **Artifacts** on plus **Design**, **Slides**, or both (before 6.6395.0, **Design** must be on).